Ten minutes of delay is harmless for a normal Claude resumption token, which has 24 hours, yet it is twice the lifetime of one special kind. That kind expires after 5 minutes and cannot be carried to a different platform, on top of being restricted to the receiving organization and workspace. In Resumable Messages (beta, header `resumption-2026-10-08`), the token with these stricter limits is the `available_on_other_model` token.